A team still depending on an older Claude version can look to a partner cloud. Amazon Bedrock (`bedrock-runtime`) is the exception for Claude Sonnet 4.5. Claude Models on Google Cloud (Google managed) is the exception for Claude Sonnet 4 and Opus 4, and Opus 4.1 remains there and on Bedrock. Anthropic lists Batch API prices for them per million tokens: $1.50 input and $7.50 output for the Sonnet pair, $7.50 and $37.50 for the Opus pair. All four carry the label "retired", used for models that may still be available on other cloud platforms.